Planning and executing growth marketing across several connected channels from one chat is the stated purpose of a plugin in the Claude marketplace. It links Claude to an autonomous AI marketing agent whose advertised scope is paid ads, search engine optimization (SEO), email, social and analytics. The agent is called Helena, and the plugin appears under the name Helena by Enrich Labs.